# Troubleshooting: mistaken expectations of the MCP Tool Annotations Interest Group

The Tool Annotations Interest Group is a Model Context Protocol (MCP) community group, first chartered on 2026-04-20, that examines the part tool annotations play in safe and usable agentic systems throughout the MCP ecosystem. These entries correct three misreadings of its role.

**Symptom: "The group discussed our proposal, but the specification is unchanged."**
Cause: the group issues recommendations, and they are not binding.
Fix: pursue the change as an SEP. The SEP process is the route by which the MCP specification is changed.

**Symptom: "A teammate treats SEP-1862 and SEP-1913 as settled because the group lists them."**
Cause: a place on the discussion agenda was read as approval.
Fix: check the status. SEP-1862 is titled "Tool Resolution (preflight checks)" and SEP-1913 is titled "Trust and Sensitivity Annotations". Both were in Draft status as of the 2026-04-20 charter, which included them in the group's initial agenda as SEPs under discussion.

**Symptom: "We raised a tool or resource topic and were told it does not fit."**
Cause: the group covers tool annotations, not everything about tools or every kind of annotation. A change to tool discovery, invocation or lifecycle is outside its scope when it does not relate to annotations. Annotation work at the resource level is tracked separately.
Fix: check whether a link to tool annotations really exists. A resource annotation topic stops being a separate matter only where it directly intersects with the design of tool annotations.